A junior estimator is typing up his first part description by hand. The customer supplied no reference of their own, and the part is so new that it has no number. He needs to know which identifying fields he must complete.

The header of the geometry estimate in the claude-for-manufacturing plugin requires six fields:

- `contract_version`, an integer
- `site`, a string
- `inquiry_ref`, the intake form's `rfq_reference`, or the inquiry's own reference where the customer gave none
- `line_no`, the intake form line being estimated, with one estimate per line
- `geometry_path`, one of `C2`, `C1`, `B`, `A` or `none`
- `drawing_revision_priced_to`, the revision every feature was read from

For his job, `inquiry_ref` takes the inquiry's own reference. The `part_number` / `part_number_verbatim` field may be null on a new part with no number yet, so he leaves it null.